To keep Code sessions in Claude Desktop on 3P from sending session details to the model provider through Auto mode review requests after February 16, 2027, an administrator turns off **Allow Auto mode** ahead of that date. That is when Claude Code's built-in safety check ends. From then on, sessions request the provider's review regardless of a variable that some administrators rely on: a value of `0` in `CLAUDE_CODE_AUTO_MODE_SERVER` doesn't prevent the request.